**Plain HTTP callbacks and unregistered addresses**

Three hosts may receive a callback over HTTP in the Claude Platform OAuth beta, all for local development: `localhost`, `127.0.0.1`, and `[::1]`. Anywhere else, HTTPS is required. A fragment is disallowed in every redirect URI. An address that isn't registered on the app gets nothing, including error details, since `auth.claude.com` sends the browser back with an error only when the `redirect_uri` parameter matches a registered URI.